A linked AWS account or Google Cloud project can't be linked to a second Anthropic organization through the Verification Portal. The link in question names the organization that creates your user profiles, whose IDs the account (on Amazon Bedrock) or project (on Claude Models on Google Cloud, Google managed) sends with Claude requests. Once one organization has the link, the portal refuses the same account or project for another. Moving it requires contacting your Anthropic account team, so choose the organization carefully before you link anything.